A team lead wants to see what an agent was blocked from reaching last Tuesday, but that sandbox has since been deleted.

The openshell-policy reference (anthropics/claude-quickstarts) keeps denied decisions on disk, each with its session, profile (the kind of agent) and agent:

```
state/denied/<profile>/<session>.jsonl
```

It does so because the OpenShell gateway's own copy is a buffer in memory. That buffer is lost when the gateway restarts or the sandbox is deleted, and an agent can push its denials out with other traffic.

These lines are a record for people and never evidence. They sit outside `state/ocsf`, so `promote` and `shrink`, the steps that keep or revoke grants, cannot read them. They are stored unparsed, one JSON string each, and the text should be read as partly the agent's. Filesystem denials are absent because OpenShell does not log them.